**A teammate mentioned the Session Report plugin for Claude Code. I assumed it's basically a token counter and nothing more. Is that right?**

No, token usage is only one of five areas. The marketplace listing for Session Report on claude.com names what its HTML report covers: "tokens, cache efficiency, subagents, skills, and the most expensive prompts." Besides the tokens your Claude Code sessions used, you can therefore look at how efficiently the cache worked, at subagent and skill usage, and at which prompts were the most expensive. All five areas appear in an explorable HTML report that the plugin generates from your local Claude Code transcripts.